Priya leads sales and pricing at a design-software company. Two jobs have landed in the same week. The company wants different prices for different parts of the world, and a large buyer has negotiated its own rate and asked to be invoiced by hand.

Both jobs appear on the Paddle plugin listing on the Claude marketplace. The plugin works through the Paddle MCP server, a remote, hosted server that an agent connects to over HTTPS. According to the listing, a connected agent can "build and evolve your pricing model, including regional pricing and migrations," which matches the first job. It can also onboard enterprise customers with custom pricing and manual invoicing, which matches the second.

Because her company's account is with Paddle, Priya can use the listing's "Add to Claude" link and bring both the regional prices and the enterprise deal to the agent.